**If our clinic's uploaded files match my issue, `research-start` lists them first but still gives me the full roadmap, correct?**

Correct. Seed documents are files your supervising attorney uploaded, and the `research-start` skill in Anthropic's legal-clinic plugin tells Claude to check the `## Seed documents` part of the plugin's CLAUDE.md for items whose purpose or filename matches the research area. Matches go in a "Seed documents to read first" block at the top of the roadmap. For each one, Claude is told to name the file, say why it matters for your question, and say what it likely covers versus where outside research is still needed. These files are the first lead, not a replacement: statutes, case law areas, secondary sources and search terms still follow.